An administrator browsing claude.ai's admin settings may see fewer plugin files than an API key can retrieve. Through the Claude Enterprise Plugins API, the files of plugins that members keep in their personal marketplaces are downloadable even where those settings do not display them. Such downloads can show up in the Compliance API Activity Feed, though an entry there is possible rather than assured. The ability belongs to any key with `read:plugins`, with `read:org_audit`, or, while the Compliance API is on, with `read:compliance_org_data`.